**Q: Code with Claude versus Code with Claude: Extended. What's the difference?**

Anthropic summed it up in two sentences when it presented the Tokyo edition: "Code with Claude is where you hear what's new. Extended is where you see it in the wild." In that framing, the main event is the place to hear about new developments, and Extended is the place to see them in real use. Code with Claude: Extended Tokyo, scheduled for 11 June 2026, was billed with founder stories, builder deep-dives and laptops-open workshops, and it was a second event just for independent developers and early-stage founders.